Agency and Automation differ, in Claude Academy's AI Fluency course, in what the person gives the AI. Agency involves establishing the AI's knowledge and behavior patterns rather than just assigning it specific tasks, so that it can work independently on the person's behalf. Automation involves instructions, which the AI follows to complete specific tasks.